**Q: Didn't one of ARIA's builders say Claude Managed Agents turned roughly five weeks of work into five days?**

Yes. Adam Hnaien, who built the factory-maintenance system ARIA (Adaptive Runtime Intelligence) with Idriss Benguezzou for Anthropic's Built with Opus 4.7 hackathon, described using Claude Managed Agents as "the difference between shipping ARIA in five days and shipping ARIA in five weeks." His reasoning was that Anthropic already hosts the infrastructure that the pair would otherwise have had to build, namely a sandboxed Python environment, secure execution, session persistence and MCP dispatching, so their week went into the product. The comparison is Hnaien's own statement about this one project, quoted in Anthropic's June 15, 2026 article on the hackathon winners.